**No confirmation prompts in Claude Code plan mode**

A user who expects Claude Code to ask before each edit or command while in plan mode cannot count on that in every session. In one case most of those prompts do not appear, and Claude Code announces it with `Session was started with bypass permissions, so plan mode won't ask before most edits or commands`. The condition behind that message is a session launched with bypass permissions, which carries over into plan mode.